`Estimated cost` is the dollar figure in the Session block of Claude Code's `/usage` command. Claude Code computes it locally from token counts at list price. The exception is when a `modelPricing` table is in effect, which an administrator sets in managed settings so that the organization's contracted rates are used. In either case the figure is an estimate and does not serve as authoritative billing.